In the Claude Messages API (`POST /v1/messages`), `organization_media_urls_disabled` is an HTTP 403 error code found in `error.details.error_code`. It reports that an admin of the organization has turned off URL sources in the Console. While that setting is off, a request cannot give an image or a document by URL, and a request that tries is rejected with this code.